Webhook routines in Claude Code are automations started by outside events, and at launch they began with GitHub. A routine is subscribed to GitHub repository events, and Claude creates a new session and runs the routine for every pull request (PR) that matches the user's filters. On April 14, 2026, Anthropic said it planned to expand webhook-based routines to trigger from more event sources in the future.